**Q: How can I tell I'm in the right folder for the Claude Academy MCP chatbot? Which files should be there?**

Look for `main.py`, `mcp_client.py` and `mcp_server.py`. These are among the main files of the Python CLI chatbot project in Claude Academy's course "Building with the Claude API", and you see them after extracting `cli_project.zip` and navigating to the project directory in your terminal. The project consists of a Model Context Protocol (MCP) client that handles user interactions and an MCP server that manages document operations. `main.py` is the file you run to start the application, using `uv run main.py` with UV or `python main.py` with standard Python.